`breaks` is the required list of quantity breaks on the supplier bid record in the claude-for-manufacturing plugin. It has one entry for every break the package asked for, including breaks the supplier did not price. In each entry, `unit_price` is null when the supplier quoted a lot, a range or nothing, and `as_quoted` keeps the supplier's words verbatim. `lead_time_first_article` and `lead_time_production` are recorded with their unit and named start event as stated, for example "5 working days from receipt of parts".